**Q: So I tap join in my Flutter app, which uses Zoom's Video SDK, and it fails right away. No delay, nothing. What's the usual suspect?**

Look at the token and the session fields. The fast decision tree in the Zoom plugin's Video SDK Flutter preflight runbook (anthropics/knowledge-work-plugins) maps this symptom as follows: "Join fails immediately -> invalid/expired token or session field mismatch."

The token in question is the session JWT that your backend generates, so check that it is valid and has not expired. The session fields that the runbook names are `sessionName`, `userName` and the role type, all of which should be resolved before the join. Check those values for a mismatch.